An application handling a streamed response from the Claude API can track where a message stands by watching the events that arrive. The sign that a new message is on its way is the MessageStart event. The sign that the current message has been completed is MessageDelta. When no further information about that message will follow, the stream delivers MessageStop.